A small business owner's ad platform and CRM (the system that holds leads and deals) tell two different stories about the same campaigns, and the owner may have no connector for pulling either set of numbers. Guidance for Claude on finding ad performance data, obtaining it without a connector and reconciling platform and CRM figures sits in the data sources reference of the ad-manager skill. That skill belongs to Anthropic's Small Business plugin, published in the GitHub repository anthropics/knowledge-work-plugins.